Two students on a capstone team were splitting up work on a campus events site with live meetings. One wanted to compare a full-page meeting with one embedded in a corner of the page; the other was writing the front end in React and TypeScript and wanted working code to start from.

The Zoom Meeting SDK Web skill, in the partner-built Zoom plugin of Anthropic's knowledge-work-plugins repository, points each of them to a different GitHub repository. According to the skill, `zoom/meetingsdk-web-sample` holds Zoom's official samples for both Client View, the full-page option, and Component View, the embeddable one. That suits the first student, since both approaches are in one place. For the second, the skill lists `zoom/meetingsdk-react-sample`, which shows React integration built with TypeScript and Vite. The addresses are https://github.com/zoom/meetingsdk-web-sample and https://github.com/zoom/meetingsdk-react-sample.